**How to Connect a Tool to Claude from the Connectors Directory**

These steps follow Anthropic's instructions from July 14, 2025, the day it launched its directory of tools that connect to Claude. The access rules are the ones that applied at that launch.

**1. Decide what the connection is for.** Anthropic suggested four uses of Claude with connected tools. Discussions with Claude can become organized Notion roadmaps. Creative briefs can become Canva social media posts. Figma files can become production-ready code. A Stripe connection gives access to customer data and payment information.

**2. Check eligibility.** All Claude users could reach the directory on web and desktop. Connectors to remote apps and services were limited to paid plan users, so a remote connection required a paid plan. Local desktop extensions were available through the Claude Desktop app.

**3. Open the directory.** Anthropic's recommended tools are listed at claude.ai/directory. A second address, anthropic.com/partners/mcp, is a place to browse featured tools.

**4. Click the button that matches the tool.** Clicking "Connect" authenticates the user. For desktop extensions, the button to click is "Install" instead.

**5. Start working.** After that step, according to Anthropic, Claude gains access to the user's work context. A person who connected Notion could then ask Claude to turn a discussion into a roadmap, and a person who connected Canva could hand Claude a creative brief for social media posts.